An on-call engineer at a fintech startup gets paged because the job that inventories Claude's Slack channels failed. The log says only "403", since the script throws away the response body.

The body is where the reason lives. For the beta Claude Tag List Slack Channels endpoint of the Claude API (`GET /v1/organizations/claude_tag/slack_channels`), the specific code is the value of `error.details.error_code`. Four codes come with HTTP status 403:

- `api_key_scope_missing`
- `claude_tag_writes_not_enabled`
- `compliance_configuration_restricted`
- `organization_level_scoped_api_key_required`

Because all four share one status, the status alone cannot tell them apart, and the job should log `error.details.error_code` with it. The endpoint can also return the Claude API's general HTTP errors, so the handler needs a fallback branch for failures that match none of these four codes.